**Keeping a Kubernetes runner unprivileged**

Behind the self-hosted Agent Proxy (public beta), a Claude Code self-hosted runner in Kubernetes runs without root, capabilities or privilege escalation. The pod template, or the Job from a `spawn-runner` hook, carries these settings:

```yaml
spec:
  automountServiceAccountToken: false
  securityContext:
    runAsNonRoot: true
    runAsUser: 1000
    runAsGroup: 1000
    fsGroup: 1000
    seccompProfile:
      type: RuntimeDefault
  containers:
    - name: runner
      securityContext:
        allowPrivilegeEscalation: false
        capabilities:
          drop: ["ALL"]
```

To stop a second start with the same secret, Jobs add `restartPolicy: Never` and `backoffLimit: 0`. The image, built without `sudo`, defines user 1000 between the proxy CA lines and `ENTRYPOINT`:

```dockerfile
RUN useradd --create-home --uid 1000 --user-group claude \
 && install -d -o claude -g claude /workspace
USER 1000:1000
```